**Code review flagged my `while stop_reason != "end_turn"` loop now that we use async tools on the Claude API. What should the condition be?**

Loop until no async call is running. An async call is a custom tool call that your application first answered with a `tool_result` carrying `"status": "running"`, and whose output you send later as a late result. Claude can return `stop_reason` `end_turn` with no tool call while such a call is still open. Your current condition exits at that point, and the call's result is never sent. Track the running calls in your own code. On `end_turn`, check that list: if any call remains, wait for a result, send it in a `user` message, and continue.